Before a logistics firm's head of alliances lets his team adopt a new Claude plugin, he has a practical question. His partner managers will be generating reviews and briefings, and he wants to know what form the results come back in and how they will look.

According to its Claude marketplace listing, the EULER for Partner Managers plugin produces self-contained HTML output styled with the EULER design system. HTML is the format of web pages, and the EULER design system supplies the visual styling. The listing states this for the plugin as a whole, whose skills serve partner-relationship managers at customer-admin scope and generate a Quarterly Business Review, pre-meeting partner briefings, a whole-portfolio pulse, and approvals triage. He can therefore tell his team to expect self-contained HTML in EULER's styling.